**Our chat UI used to show reasoning summaries live. Since we moved to Claude Sonnet 5.6 it sits quiet for a while and then the summary shows up. Did we break streaming somehow?**

That pattern matches a change in timing between the models. When you request thinking summaries from the Claude API with `display: "summarized"`, Claude Sonnet 5.5 streams each summary while the reasoning is in progress. Claude Sonnet 5.6 delivers each summary once the reasoning has ended. The rest of the response streams as usual.

Your streaming client needs two updates for the wait on Claude Sonnet 5.6. It should show the user some sign of progress, and it should avoid timing out before the summary arrives.